**Ticket triage: three EFS user profile requests in the platform team's queue**

Each ticket below concerns Enterprise Frontier Safeguards (EFS) and the path in which one user profile serves a whole application. None of the three applications has an approved user profile yet.

**Ticket A: "We clicked No in the Claude Console. Are we approved?"**
The team is on Claude Platform and holds its key and bucket. The Console asked about end users, and the team answered **No** with EFS selected. That answer creates or selects the user profile, but approval is a separate step that comes from Anthropic. Resolution: wait for the approval, and ask the Anthropic account team when following up.

**Ticket B: "The Console never showed us an end-user question."**
This team is also on Claude Platform, holds its key and bucket, and its answer about end users is No. Since the Console didn't ask, the team creates an `application` user profile and then requests EFS approval for it. The resolution would be identical for a team that turned on EFS with the Admin API. The request goes to the account team; an organization lacking one uses the Anthropic sales team's page, https://claude.com/contact-sales.

**Ticket C: "Please create a profile for our Claude Platform on AWS deployment."**
Put this one on hold. The whole-application path is for Claude Platform, while Claude Platform on AWS belongs with the cloud platforms. For a cloud platform, the account team needs to be asked before any user profiles are created. Resolution: send the question to the account team and create nothing yet.